**`append` on the `claude_code` preset (Claude Agent SDK)**

`append` is a property of the `claude_code` preset, the system prompt that the Claude Code CLI uses. It adds custom instructions after the preset while preserving all built-in functionality. In TypeScript it sits in the `systemPrompt` object, and in Python it is a key of the `system_prompt` dictionary given to `ClaudeAgentOptions`.

```typescript
systemPrompt: {
  type: "preset",
  preset: "claude_code",
  append: "Always include detailed docstrings and type hints in Python code."
}
```

```python
ClaudeAgentOptions(
    system_prompt={
        "type": "preset",
        "preset": "claude_code",
        "append": "Always include detailed docstrings and type hints in Python code.",
    }
)
```